When Claude calls a tool, the arguments it produces are handed to a function that the developer wrote, and that function assumes certain types. Validating the parameters against the tool's JSON Schema keeps the assumption true: the function gets correctly typed arguments, provided the response stopped with `tool_use`. On the Claude API, this schema enforcement for tool inputs is named strict tool use, and a tool opts in with `strict: true`.